**`aws_session_token` in Python's `AnthropicBedrock`**

`aws_session_token` lets `AnthropicBedrock`, the Python client for Claude on Amazon Bedrock imported from `anthropic`, work with temporary AWS credentials. The constructor also accepts `aws_access_key`, `aws_secret_key` and `aws_region`.

```python
from anthropic import AnthropicBedrock

client = AnthropicBedrock(
    aws_access_key="<access key>",
    aws_secret_key="<secret key>",
    aws_session_token="<session_token>",
    aws_region="us-west-2",
)
```

Omit `aws_region` and the SDK searches for a region: `AWS_REGION` / `AWS_DEFAULT_REGION` first, then the region set for your boto3 session or AWS profile, `~/.aws/config` included. An empty search ends in `ValueError`.